**Custom connector runtime in Claude**

Custom connectors, which are MCP servers added to Claude by URL, run on the same runtime as connectors published in the Connectors directory. Three areas are exceptions: MCP Apps, file transfers, and skill scanning. A feature that works in a custom connector will also work once the connector is published, unless that feature reads the directory listing or isn't available to every organization.